**Must I write my own paging loop for Academy enrollments?**

*I saw `next_page` in the JSON and started building a while loop in Python.*

You can drop it. When you iterate over the result of the Claude Academy enrollments call in the Anthropic Python SDK, the SDK automatically fetches more pages as needed:

```python
enrollments = client.organization.academy.enrollments.list(
    order_by="updated_at", order="asc", limit=1000
)

for enrollment in enrollments:
    print(enrollment.course_id)
```

Here `client` is an `anthropic.Anthropic()` instance. Note that `limit` is the page size, not the total, so the loop continues past the first 1,000 enrollments when there are more. This Admin API endpoint is for Claude Enterprise organizations without HIPAA readiness enabled, and it needs a key with the `read:academy` scope.